**Q: I think we should collect security and audit requirements before we design our production agent, not at the end. Am I right to push for that?**

Yes, and Anthropic's article "Don't let infrastructure slow down your agent build" recommends the same order. Its week-one list asks for a written list of the information security, privacy and audit requirements for the agent and for each component, before design starts. It also recommends asking information security, privacy and auditing teams for their requirements before production-grade building begins. Security, compliance and audit teams usually own these requirements. The article notes that the process can slow down when the requirements are spread across several teams.